**`tools/call` and task-augmented execution in MCP**

`tools/call` is the only Model Context Protocol method listed as supporting task-augmented execution in SEP-2663 (created 2026-04-27), the proposal that defines the Tasks extension. Task-augmented means the server can answer with a task for the client to poll in place of a final result. The extension may be extended to other request types in the future, so implementations SHOULD be designed to accommodate additional types. SEP-2663 is a Final historical record, and the current specification is authoritative.